# FAQ: Suggested Prompts in the Code Tab of Claude Desktop

**What is the gray text in my prompt box?**
It is a suggested next prompt. The Code tab, which is Claude Code inside Claude Desktop, can display one after Claude replies.

**Where does it come from, and does it cost anything?**
Claude Code builds each suggestion from your conversation by making a short background request. That request counts toward your plan's usage limits or your API costs.

**I pressed Enter and the suggestion wasn't sent. Why?**
A suggestion has to be accepted first. Press **Tab** or **Right arrow** to place the text in the prompt box, change it if you like, and then press **Enter** to send it.

**How do I ignore it?**
Start typing your own prompt. No separate dismissal step is needed.

**Why did it vanish when I attached a screenshot?**
Suggestions show only while the prompt box is empty and has no attached files, so either typed text or an attachment hides them.

**Can I turn suggestions off?**
Yes, for local, SSH, and WSL sessions. Open **Settings > Code** or **Settings > Claude Code** and switch off the **Prompt suggestions** toggle.

**I switched the toggle off, yet an open session still suggests prompts. Is something wrong?**
No. Each session stops showing suggestions the next time it starts, so one that is already running can keep displaying them until then.